Delegation, Description, Discernment, and Diligence are four elements that Anthropic's education team teaches together on Claude Academy. Their purpose is to help a person work with AI in an effective, efficient, ethical, and safe manner. Taken as a set, these four D words are known as the 4D framework of AI Fluency.